An AI agent on a team gets no context from a hallway conversation, a private message or a restricted document, according to Anthropic. Its understanding comes entirely from searchable text: Slack, code, docs and meeting notes. For that reason Anthropic advises teams to share information openly, advice it presents as the first lesson, "Work in public and give agents broad context," in "Building effective human-agent teams."